**Sharing connections and threads across Claude API requests in Java**

Connection and thread pools work more efficiently when many requests use the same ones. In the Anthropic Java SDK those pools belong to the client, so building a fresh client for each request produces separate pools that nothing else reuses. The rule is to keep a single client for the whole application. If some requests temporarily need other settings, `withOptions()` on the existing client gives a modified configuration over the same pools.